**Neither Python nor TypeScript: calling Voyage AI from another language**

A backend written in some other language can still obtain Voyage AI embeddings, because an HTTP request is enough. The kind of key decides where the request goes. A MongoDB Atlas model API key that is scoped to a geography must be used with the endpoint of that geography. Any other Atlas model API key works with `ai.mongodb.com`, and the request goes to `https://ai.mongodb.com/v1/embeddings`. That URL belongs to the Atlas Embedding and Reranking API.